**Q: My scVI loss went to NaN. That's purely a learning rate problem, right?**

Not necessarily. The scvi-tools troubleshooting guide in Anthropic's Bio-Research plugin (repository anthropics/knowledge-work-plugins) lists three causes of a NaN training loss: numerical instability, bad data, or learning rate issues. Its first two fixes target the data. Filter out problematic cells and genes, then drop any cell whose counts sum to zero. The third fix relies on gradient clipping, which the guide says is built into scvi-tools, with training run for up to 200 epochs and early stopping on.

```python
sc.pp.filter_cells(adata, min_genes=200)
sc.pp.filter_genes(adata, min_cells=3)

adata = adata[adata.X.sum(axis=1) > 0].copy()

model.train(max_epochs=200, early_stopping=True)
```